**I assumed a Claude plugin needs a server, skills, and a UI before it counts as finished. All I have is a couple of skills. Is that enough?**

Yes, it is. A plugin for Claude can bundle four kinds of pieces: an MCP connector that reaches your product or data, skills that teach Claude your workflows, an MCP App that shows interactive UI in the conversation, and commands and agents. You can mix them in any combination, and a plugin holding just one of them is complete. A skills-only plugin is therefore a whole plugin, and so is one with nothing except a connector. Add the other pieces only when your integration calls for them.